Required-field fabrication, failure mode 2 in the catalog of Anthropic's clinical-note-extract skill, arises when the extraction schema marks a field as required and the clinical note lacks it. The catalog says the model then completes the field itself. Its two examples are "June 2020" becoming "2020-06-01" and a redacted drug name becoming a plausible drug. The skill, found in the anthropics/healthcare GitHub repository, prevents this with Rule 2, null by default.